**Q:** We look up the customer's user profile first, see `connected`, then send the request. Sometimes it still fails with a 402 or 403. Isn't the status check supposed to rule that out?

**A:** The status check can't give you that guarantee. In Claude Platform OAuth linked billing (beta), `connection_status.type` from `GET /v1/user_profiles/{id}` set to `connected` tells you that a connection between the profile and your app is active. It isn't a promise that a given request bills the customer. Your code has to handle the `403` codes and the two `402` billing errors on every request that bills a linked customer, whatever the earlier lookup returned.